**When list cost exceeds the cap**

A session's list cost can go past the limit you set in Claude Managed Agents (beta) when async tools are enabled and the agent calls tools from its own scripts. The reason is that reaching the cap doesn't necessarily halt open work. The server tests the limit ahead of every model request and each time a script makes a call. This limit is the session budget, which can't be added after the session exists.